**A leftover beta to clean up in agent code**

An agent that runs a search tool, reasons about the result and then calls another tool once had to opt in to that middle step. With extended thinking (`"enabled"` plus `budget_tokens`), the Claude API allowed thinking between tool calls only through a beta and only on some models. After the agent's Claude Sonnet 4.6 requests move to adaptive thinking, the capability is built in and needs no opt-in. The entry to delete from the request's betas is `interleaved-thinking-2025-05-14`.